# Which Delete Skill request fits your platform?

Deleting a Skill uses the `DELETE` method, and the URL ends in `/v1/skills/$SKILL_ID`, on each of the four platforms below. All four examples send `anthropic-version: 2026-10-21`. The host and the authentication differ, so choose by the platform through which you reach Claude.

**You call the Claude API directly.** Use `api.anthropic.com` with your API key as a bearer token.

```bash
curl https://api.anthropic.com/v1/skills/$SKILL_ID \
    -X DELETE \
    -H 'anthropic-version: 2026-10-21' \
    -H "Authorization: Bearer $ANTHROPIC_API_KEY"
```

**You use Claude Platform on AWS.** Sign the request with SigV4, which curl does through `--aws-sigv4`, using your AWS credentials. The region is part of the host name, and the workspace ID goes in a header.

```bash
curl https://aws-external-anthropic.$AWS_REGION.api.aws/v1/skills/$SKILL_ID \
    -X DELETE \
    -H 'anthropic-version: 2026-10-21' \
    --aws-sigv4 "aws:amz:$AWS_REGION:aws-external-anthropic" \
    --user "$AWS_ACCESS_KEY_ID:$AWS_SECRET_ACCESS_KEY" \
    -H "x-amz-security-token: $AWS_SESSION_TOKEN" \
    -H "anthropic-workspace-id: $ANTHROPIC_AWS_WORKSPACE_ID"
```

**You use Google Cloud, Anthropic managed.** The project and the workspace ID both belong in the URL, and the bearer token is an access token printed by gcloud.

```bash
curl https://claude.googleapis.com/v1/projects/$ANTHROPIC_GOOGLE_CLOUD_PROJECT/locations/global/workspaces/$ANTHROPIC_GOOGLE_CLOUD_WORKSPACE_ID/invoke/v1/skills/$SKILL_ID \
    -X DELETE \
    -H 'anthropic-version: 2026-10-21' \
    -H "Authorization: Bearer $(gcloud auth application-default print-access-token)"
```

**You use Microsoft Foundry.** The resource name opens the host, the path begins with `/anthropic`, and the key goes in a header named `api-key`.

```bash
curl https://$ANTHROPIC_FOUNDRY_RESOURCE.services.ai.azure.com/anthropic/v1/skills/$SKILL_ID \
    -X DELETE \
    -H 'anthropic-version: 2026-10-21' \
    -H "api-key: $ANTHROPIC_FOUNDRY_API_KEY"
```

In short, the Claude API and Google Cloud examples authenticate with `Authorization: Bearer`, the AWS example with a SigV4 signature, and the Foundry example with `api-key`.